**Keeping Claude's browser away from `169.254.169.254` and `localhost`**

The cloud metadata address `169.254.169.254`, other link-local addresses and private network ranges can be blocked with egress rules on the browser's container. Loopback, meaning `localhost` and `127.0.0.1`, remains reachable as far as rules enforced outside the container are concerned. All of these destinations matter because a clicked link or a redirect can send the browser there without a new `navigate` call to check. Passing a URL policy to the browser toolset, in beta in Anthropic's Python and TypeScript SDKs, therefore leaves these routes open.